# Entity Versus Relation Baselines in the claude-cookbooks Knowledge Graph Evaluation

The knowledge graph evaluation in Anthropic's claude-cookbooks repository publishes expected score ranges for two tasks. Entity extraction finds the named things in a text, and relation extraction finds the edges that connect them. Precision measures how much of the extracted output is correct, recall measures how much of the hand-labeled gold set was found, and F1 combines both.

| Metric, recorded with `claude-haiku-4-5` | Precision | Recall | F1 |
|---|---|---|---|
| Entities | 0.80–0.90 | 0.70–0.85 | 0.75–0.85 |
| Relations | 0.70–0.85 | 0.55–0.70 | 0.60–0.75 |

**Where the tasks differ.** In this `claude-haiku-4-5` baseline, every relation range sits lower than its entity counterpart, and relation recall, at 0.55–0.70, is the lowest row entry. The README calls relation recall "the hard number". Its explanation is that the extractor tends to be conservative, preferring fewer high-confidence edges over exhaustive coverage. A prompt tuned for higher recall, for example with "extract every stated relationship, even minor ones", trades precision for recall.

**What the tasks share.** Both rows were recorded with `claude-haiku-4-5` and the extraction prompt from the knowledge graph guide. The README describes all the ranges as indicative, since model non-determinism makes actual scores vary from run to run. Both rows also predate a change of default: the scoring script `eval_extraction.py` now defaults to `claude-haiku-5-5`, so it has to be re-run to refresh the figures.